Finding coverage gaps and getting a general vibe check on a commerce agent are good uses for a test where one model plays the user and a judge grades the full conversation. Measurement is not, because pairing two non-deterministic systems demands larger samples, raises cost per trial, complicates judging, and makes failures hard to attribute. Cases discovered this way should each be rewritten as a snapshot eval that starts from a directly constructed state. That is Anthropic's verdict on simulated-user evals in its September 2, 2026 commerce agents guide.